# Design note: choosing a logging level for an EFS bucket on Amazon S3

**Context.** A team uses customer-owned storage, its own Amazon S3 bucket, with Enterprise Frontier Safeguards (EFS), which is in beta. It wants to decide how much of Anthropic's activity AWS CloudTrail should record.

**Option A: rely on Event history.** Whenever Anthropic assumes one of the team's IAM roles, CloudTrail writes a record in the team's own account. CloudTrail **Event history** holds these records for 90 days and needs no setup. Anyone looking for them has to select `us-east-2`, because only one AWS region is displayed at once. This option answers questions about when Anthropic assumed a role and for what sort of work, since each record has a source identity naming the kind of work.

**Limit of Option A.** It cannot show which objects Anthropic read, wrote, or deleted. Those operations are Amazon S3 data events, which **Event history** doesn't display.

**Option B: add data event logging.** Turning on data event logging for the bucket makes CloudTrail record object reads, writes, and deletes. AWS charges for this logging, so the option has a cost that Option A lacks.

**How the two fit together.** The source identity isn't limited to the record of the role assumption. Every subsequent call within that session carries it too, so the calls that follow an assumption are labelled with the same kind of work.

| Question | Sufficient option |
| --- | --- |
| Did Anthropic assume a role in the last 90 days? | A |
| What kind of work was the session for? | A |
| Was an object read, written, or deleted? | B |

**Decision.** The team uses Option A for questions about roles and sessions, and enables data event logging on the bucket if it needs object-level records.